**Q: I clean up tool arguments before running them and trim whitespace from Claude's text. Which version goes back in the history?**

The original, in both cases. On Claude models with preserved thinking, the Claude API checks each thinking block against the conversation that produced it. Store the `messages` array exactly as you sent it and the assistant content exactly as you received it.

For tool calls, echo `tool_use.input` as the API produced it. You can keep a normalized copy for your own execution, as long as that copy is not what you replay. Text blocks go back untrimmed. In practice you hold two versions of the tool arguments: the cleaned one your tool runs on, and the untouched one sent on later requests.